**HTTP 400 from List chats after 2026-09-22**

An HTTP 400 response is what a request to the Claude API's List chats compliance endpoint receives after 2026-09-22 if it restricts chats both to particular users and to an update-time window. Any update-time bound triggers the rule, whether upper or lower. The deprecated combination is `user_ids[]` plus an `updated_at.*` filter on `GET /v1/compliance/apps/chats`. Per-user listing remains possible with `created_at.*` filters or with no time filter.